**Q: How is credit assigned to individual changes once a measured Claude API latency search has picked its results?**

By taking them away. In the measured latency search for a Claude API workload, each change that was kept is removed once, and doing so gives that change's share of the improvement. If a chosen setup keeps three changes, each of the three gets removed one time.

This is the sixth of seven stages. It comes after the two results are chosen (the best setup at no more than today's cost and the best within the cost limit per task) and before the final stage, in which both results are re-run in a fresh pass to produce the reported numbers.